Knowing that a project uses Claude "on Google Cloud" is not enough to say which features it has, since two distinct offerings fit that description. Statuses given for Vertex AI apply to the Google managed one. The second offering has its availability described separately, so Vertex AI statuses should not be carried over to it. That second offering is named Claude Models on Google Cloud (Anthropic managed).